**Security, backup, validation, unique matching: duties that come with the text editor tool**

The Claude API text editor tool (`str_replace_based_edit_tool`) lets Claude view and modify files through code that runs in your environment. Offering it brings four responsibilities:

1. **Security:** the tool has access to your local filesystem, so put proper security measures in place.
2. **Backup:** always back up important files before allowing edits to them.
3. **Validation:** check all inputs so that no unintended change goes through.
4. **Unique matching:** confirm that each replacement matches exactly one location, which avoids unintended edits.